During a quarterly dependency review, the owner of a freight-customs tariff lookup notices that its Claude Sonnet 4.6 calls hand the model a fixed reasoning allowance. Nothing is failing, so she asks whether the code needs attention.

The allowance is extended thinking: `thinking: {type: "enabled", budget_tokens: N}`, where N is a budget the developer picks. The Claude API still accepts it on Claude Opus 4.6, Claude Sonnet 4.6 and Claude Mythos Preview, which explains why the service runs normally. On the two Claude 4.6 models, however, it is deprecated.

For all three models, a move to adaptive thinking is worth considering. With `thinking: {type: "adaptive"}`, Claude determines how much reasoning each request needs, and in Anthropic's evaluations this reliably performs better than extended thinking. She would drop `budget_tokens` and set depth with `output_config.effort`.